A developer writes a custom Playwright driver for an agent that compares insurance quotes across tabs. Everything passes locally through the SDK, but the Claude API rejects a request after a pop-up opens. The driver had given two tabs the same ID.

The browser toolset, in beta in Anthropic's Python and TypeScript SDKs, leaves several rules about the state report unchecked. That report is what the driver supplies through the `_browser_state` method in Python or `browserState` in TypeScript. The SDK doesn't verify that tab IDs are unique or count the tabs, and it doesn't always verify that one tab is active. The API does enforce these rules and rejects a report that breaks them. The fix belongs in the driver: assign each tab a distinct ID, mark one tab active, and watch the tab count.